Removing a metadata key from a work item in a self-hosted environment is done by sending that key with a null value; adding or changing one is done by sending it with a string. Sending no patch at all leaves the stored values untouched. All three outcomes are controlled by the `metadata` field in the body of the Claude API's beta Update Work Item endpoint. The following body deletes `foo`:

```json
{
  "metadata": {
    "foo": null
  }
}
```